An admin who opens Windows, Office, or Claude records without knowing when a problem happened is missing the key to all of them. For that reason, an investigation of an Office crash or hang in a Claude for M365 session begins with questions to the person who hit it. When did it happen? Which app was it, for example Excel or Word? Did the app close, or did it stop responding? These three answers make up the user's report, which is gathered before any log is read.